`repo:your-org/your-repo:environment:production` is the recommended `subject_prefix` for GitHub Actions deploy jobs that reach the Claude API through Workload Identity Federation (WIF). GitHub writes the `sub` claim of environment-gated deployments as `repo:<owner>/<repo>:environment:<name>`, so this value matches runs deploying to the `production` environment of that repository. The rule is only half of the setup: the `production` environment should also be gated with required reviewers in GitHub.

```json
"match": {
  "subject_prefix": "repo:your-org/your-repo:environment:production",
  "audience": "https://api.anthropic.com"
}
```